An attorney has just submitted a subsidiary's annual report and wants it to stop appearing as pending. The manual update in the entity-compliance skill of the corporate-legal plugin (anthropics/claude-for-legal) handles a single filing like this. He runs:

```
/corporate-legal:entity-compliance --update
```

He then tells Claude what was filed, when and for what fee. The skill's own example reads: "We filed the Delaware annual report for [Entity] on March 1. Fee was $450."

From that statement, Claude changes four fields in the tracker file, `compliance-tracker.yaml`. It sets `last_filed` to the March 1 date, `last_fee` to $450 and `status` to `current`, and it refreshes `last_updated` in the tracker's metadata. As after any update, Claude shows a summary of changes and the next action. A user whose role is Non-lawyer must first explicitly confirm that an attorney or qualified registered agent reviewed the filing.